`Queryfreebusy` is the Zoom Calendar API operation that queries free/busy information for a set of calendars, and it uses POST rather than GET. `Getcolor` retrieves the color definitions for calendars and events with a GET. In the partner-built Zoom plugin's inventory in anthropics/knowledge-work-plugins, each is the only operation under its tag, freebusy and colors respectively.

```
POST /calendars/freeBusy   Queryfreebusy
GET  /calendars/colors     Getcolor
```